One teammate at a solar installation company has a Claude setup tied to her one-to-one chat with Claude, and a developer's script can't edit its instructions. Every attempt returns `400` with `bundle_attachment_not_supported`.

The Claude Tag API, in beta for Claude Enterprise organizations only, returns that code when a Bundle has an attachment it doesn't support editing. Examples are the organization, an environment, a member's account, a project, a member's one-to-one chat with Claude, or an Enterprise Grid as a whole. The refusal applies even to a request that would change nothing, so resending the current values fails too. One operation stays open: the script can still delete that Bundle's credentials through the API. The instruction edit, like other changes, is made in claude.ai.